`cache_control` breakpoints, the markers that end a cached prompt prefix, are limited to 4 per Claude API request. A breakpoint may be attached to any content block. That covers system text blocks, tool definitions, and message content blocks of type `text`, `image`, `tool_use`, `tool_result` and `document`. A marker on a system text block is written as follows:

```json
"system": [
  {"type": "text", "text": "<large shared prompt>", "cache_control": {"type": "ephemeral"}}
]
```